Ingrid manages a published Claude connector for a document-signing service. Staging tests pass, but she wants to see automatic sign-in work against the real production address before declaring support, and that connector shows no setup option yet.

Enterprise Managed Auth, which Claude calls auto-connect and offers on Team and Enterprise plans, can be tested at a published listing's URL before Anthropic marks the listing as supporting it. Since Ingrid's organization owns the listing, the developer portal opens the setup for her:

1. Add the connector to the organization that owns the listing.
2. Open the listing in the developer portal at https://claude.ai/directory/manage.
3. On the **Auto-connect** card, click **Set up auto-connect** next to **Test in your organization**.

She tests as an Owner or Primary Owner. Testing that URL from another organization takes an email to `mcp-review@anthropic.com` instead.